**Where do agent instructions live in Claude Managed Agents, and what is the field called in Ruby or Go? We rely on `systemPrompt` plus several `CLAUDE.md` files today.**

They live in one `system` string on the agent. Claude Managed Agents (beta) maps both Claude Agent SDK sources of instructions to that field: the `system_prompt` option (`systemPrompt` in TypeScript) and the `CLAUDE.md` hierarchy. The spelling varies by SDK language: `System` in C# and Go, and `system_` with a trailing underscore in Ruby. In Python:

```python
from anthropic import Anthropic

client = Anthropic()

agent = client.beta.agents.create(
    name="weather-agent",
    model="claude-opus-5-6",
    system="You are a concise weather assistant.",
)
```

Since the string belongs to the agent definition, an update that changes it produces a new server-side version of the agent.